Darnell automates reports for a logistics firm and writes nearly all of his scripts in PowerShell. He would like a small readout at the bottom of Claude Code on his Windows PC, and he doesn't want to learn Bash to get it.

The Claude Code status line, a bar that displays whatever a configured script prints, can run a `.ps1` file. The script must be invoked through `powershell` in the `command` field of `settings.json`:

```json
{
  "statusLine": {
    "type": "command",
    "command": "powershell -NoProfile -File C:/Users/username/.claude/statusline.ps1"
  }
}
```

On Windows, Claude Code routes status line commands through Git Bash when it is installed and through PowerShell when it is absent. This form of the command works with either route. Darnell replaces `username` with his own and keeps the forward slashes, since Git Bash would consume unquoted backslashes as escape characters.